**Having Claude find and read files kept in Drive**

A person may keep planning documents in Google's file storage and want Claude to locate one and read its contents. Two abilities are needed for that request: searching among the files and reading the one that matters. In the Claude apps, both come from the Google Drive connector. The Google Calendar connector is not the fit here, since its work concerns meetings, attendees, availability and events.